A server author prefixes her tool names by hand, such as putting "billing" in front of related tools, so that they look grouped. She has heard that an official rule for grouping is coming and wants to know whether to rewrite everything to comply.

There is nothing to comply with yet. The Model Context Protocol (MCP) Progressive Disclosure Working Group lists an item named "MCP Grouping Convention v0.1" on its agenda, but its status is Proposed and it has no champion so far. Even when written, it is planned as a documented pattern for grouping MCP primitives (tools, resources, prompts and tasks), not a spec. The group can document patterns but cannot require specific client or server behavior. She can keep her naming scheme for now and bring her experience to the group.